The runbook for a car-wash franchise's reporting service says to remove the old Claude secret, then paste in a fresh one "within a few minutes." Its author assumed the removed secret would linger long enough to cover the gap.

It does not. Deleting a Compliance Access Key or a Console Admin API key, the two key types the Compliance API accepts, applies from the next request onward, and no grace period exists. Every call between removal and redeployment would fail.

Reordering the runbook avoids the outage:

1. Create a new key with the same scopes (permissions) as the old one.
2. Point the reporting service at the new key.
3. Confirm that its calls succeed.
4. Delete the old key.

The old key stays valid through the first three steps, so a failed check in step 3 still leaves the service a working credential.